`dream.status` drives the Python SDK polling loop for a Claude Managed Agents dream, the research-preview job that rebuilds a memory store from past sessions. The loop continues while the value is `pending` or `running`, sleeps 10 seconds, and fetches the dream again by ID:

```python
while dream.status in ("pending", "running"):
    time.sleep(10)
    dream = client.beta.dreams.retrieve(dream.id)
```

Dreams run asynchronously. A typical one needs minutes to a few hours, and the number of input transcripts drives the duration.